**I'm porting our "remove budget" helper for Claude Managed Agents from Python to Go, and Java, Rust and PHP come next. What replaces `budget=None`?**

Those four SDKs each have a dedicated form for sending the null that removes a session's budget in Claude Managed Agents (beta).

Go:

```go
Budget: param.NullStruct[anthropic.BetaManagedAgentsBudgetLimitParam]()
```

Java:

```java
.budget(Optional.empty())
```

Rust:

```rust
.budget(Nullable::Null)
```

PHP, which passes it as an extra body parameter:

```php
requestOptions: ['extraBodyParams' => ['budget' => null]]
```

All four correspond to `"budget": null` in the update request. The effect is irreversible in every language: once the budget is removed, the session no longer accepts a non-null `budget`. Any work that had paused at the cap also resumes automatically, so guard the helper against accidental calls.